**An unconfirmed tool name is not necessarily wrong (TypeScript Agent SDK)**

The Claude Agent SDK lets you prove that a tool name is known, but not that it is invalid. MCP tools and certain built-in tools are missing from the exported list, so a legitimate name may match nothing. Treat a hit in either lookup as confirmation and a miss in both as undecided. The lookups are membership in `BUILTIN_TOOL_NAMES` and an own key of `LEGACY_TOOL_NAME_ALIASES`, alpha constants from Agent SDK v0.3.301 onward.

```typescript
function checkToolName(name: string): "confirmed" | "unknown" {
  if ((BUILTIN_TOOL_NAMES as readonly string[]).includes(name)) return "confirmed";
  if (Object.hasOwn(LEGACY_TOOL_NAME_ALIASES, name)) return "confirmed";
  return "unknown";
}
```